**Rendering what Claude produces around tool calls**

A transcript viewer for Claude API agents handles two kinds of content near tool calls. One is reasoning between calls, which always sits in thinking blocks on Claude Mythos Preview, Claude Mythos 5, 5.1, and 5.2, Claude Fable 5, 5.1, and 5.2, Claude Sonnet 5.5 and 5.6, and Claude Opus 4.7, 4.8, 5, 5.5, and 5.6. The other is a remark ahead of a call. It comes as a `text` block, or on some models inside a `thinking` block, where it's called a progress update.